A scheduler watching checks of Anthropic's beta Access Transparency transparency log should not simply retry a verification failure. The response is to save the output and state file and contact Anthropic support or your account representative. Before escalating a case where every new event's inclusion proof misses the signed root hash, confirm that your release rebuilds the newest leaf version (log entry format). `axt-verify` reports such failures with status `1`. It returns `0` when nothing failed, which can still include not-logged events and, in `run`, pending ones.